A junior associate is reviewing a beverage client's new name and bottle design. She worries that the packaging resembles a household-name competitor's and that the name could weaken that well-known brand.

The `clearance` skill in Anthropic's claude-for-legal ip-legal plugin will take her only part of the way. As a first-pass trademark triage, it does not evaluate trade dress, trademark dilution or famous-mark claims beyond a preliminary flag. On dilution it gives a specific reason: a claim under the TDRA requires a fame analysis, and the skill does not attempt one. The associate can expect at most a preliminary flag on the packaging and the famous competitor in the memo from `/ip-legal:clearance`. The assessment of those claims has to be done outside the skill.